**First time doing this. I've lined up the people with the right permissions. Do the cloud accounts themselves have to be in any particular state before I link them to Anthropic?**

Two conditions concern the accounts and not the people. First, if your company has both internal use and customer use of Claude, keep them in separate cloud accounts. Internal use means things like assistants or coding help for your team, and customer use means a product or service that people outside your business use.

Second, for Microsoft Azure only, a Claude model has to be deployed in Microsoft Foundry in the subscription already. Settle both before you start linking in Anthropic's Verification Portal.